# Decision guide: cached content in `prompt` or in `system`?

A Claude Code mod that calls `$.model.complete` can cache static content, such as shared instructions, by passing `prompt` or `system` as an array of `{ text }` blocks and marking the last static block `cache: true` (Claude Code v2.1.292 or later). That mark is the cache breakpoint, and everything up to it is the cached prefix. The default choice is the start of `prompt`.

| Situation | Field for static content |
| :- | :- |
| Requests known to go directly to the Claude API, with an API key or a Claude subscription | Either |
| Amazon Bedrock, Claude Platform on AWS, Google Cloud's Agent Platform, Microsoft Foundry, or an LLM gateway | `prompt` |
| A mod that other people run | `prompt`, since the author doesn't pick their provider |

**The request's structure explains the rule.** Given a text `prompt` and no `tools` or `from` option, the request holds the mod's chosen `model`, one user message with the `prompt`, and a system prompt, with no tools and no CLAUDE.md or other project context. The system prompt isn't only the mod's `system` text: Claude Code puts a short attribution block ahead of it.

The fingerprint in that block derives from the start of the user message. At `api.anthropic.com`, the block is stripped before caching. Other endpoints take it as part of the prompt, so when `prompt` opens differently from one call to the next, a breakpoint in `system` can miss.

**Choosing `prompt` doesn't leave `system` uncached.** The prefix runs `system` first and `prompt` second, so a breakpoint in `prompt` includes `system`. The same ordering means `system` has to stay constant, because a call with another `system` value misses the cache.